**Q: What security stance does the Claude for Healthcare contracts skill take toward the documents it reads?**

It treats contract text as untrusted input. The skill's README says the design keeps the blast radius "structural, not behavioral", so the limits come from how the system is built. Examples include a primary extraction sweep that holds no tools, a fixed tool allowlist for the MCP reader agent, and filesystem paths that enter through a single module. Those measures do not make arbitrary material safe to process, and the README ends its security list with a direct warning: "Don't run this on a corpus you don't trust."